**I figured a self-hosted Claude Managed Agents worker uses one credential for everything, memory stores included. Wrong?**

Wrong where memory stores are concerned. Their endpoints turn away the environment service key (`ANTHROPIC_ENVIRONMENT_KEY`). What they accept is the per-session `secret`, spelled `Secret` in the C# and Go SDKs, which a work item can carry when your worker claims it. The worker uses that value in place of the environment service key.

Handle it narrowly. Hand the `secret` only to the sandbox that serves the session it belongs to, don't write it into images or shared volumes, and never let it reach a log. Self-hosted sandboxes are in beta under the `managed-agents-2026-04-01` header.